Zero scrap on the night shift could mean a very good night, or it could mean the scrap records never reached the report. A shift supervisor looking at that zero has no way to choose. The core rule in `shared/absent-is-not-zero.md`, the guidance shared across Anthropic's Claude for Manufacturing plugin, is written for such a figure: "Before reporting any figure, ask what would make it look like this if the plant were fine, and what would make it look like this if the data were broken. If you cannot tell the two apart, say so instead of picking one." A skill following the rule considers both explanations for the zero. If the available data cannot separate a clean shift from a missing record, the output tells the supervisor that, and it does not report the zero as a result.